**Where the numbers are after a Voyage AI call in Python**

The return value of a Voyage AI embedding call in Python is an object, and the vectors sit one level inside it. Two input strings sent to `voyage-4` yield two vectors of 1024 floats apiece, reached by position:

```python
import voyageai

vo = voyageai.Client()
result = vo.embed(
    ["Sample text 1", "Sample text 2"], model="voyage-4", input_type="document"
)
first, second = result.embeddings[0], result.embeddings[1]
```

Position 0 belongs to the first string and position 1 to the second. The list being indexed is `result.embeddings`, which the `voyageai` package fills with a vector per text passed to `embed()`.